**Why a member's sign-out may go unrecorded**

If a member's email domain has not been verified by the parent organization, that member's sign-outs, social logins, email link sign-ins, and account deletion are no longer logged. Such events are activities that belong to the member's account, and since November 13, 2026 the Activity Feed of the Compliance API on Claude Platform keeps new ones only for addresses on verified domains. Entries from before that change remain available. Recording of SSO sign-ins was not altered.